An online quiz night runs in the browser on the Zoom Video SDK, and its developer, Aoife, needs two behaviors. The host's app must announce each new round to everyone, and sometimes it must nudge just one player.

One method on the command channel, the SDK's route for custom data within a session, handles both. After joining, `client.getCommandClient()` returns an object that the Zoom plugin's Web example (in Anthropic's knowledge-work-plugins repository) names `cmdClient`. The number of arguments given to its `send` method decides who receives the command.

```javascript
const cmdClient = client.getCommandClient();

cmdClient.send(message);          // broadcast to all participants
cmdClient.send(message, userId);  // one specific participant
```

Aoife passes only the message for round announcements, which reach all participants in the session. For the individual nudge she adds that player's user ID as the second argument.